Grace opens a Code session on her work laptop in the Claude desktop app and finds that her synced plugins and her claude.ai skills are missing, though a few company plugins still work. IT pushed a device policy the day before.

That pattern fits `disableSideloadFlags`, a managed Claude Code setting. When it reaches a device through MDM, OS-level policy or a managed settings file, the desktop app stops passing the plugins it manages itself to Code sessions on the user's machine. That includes plugins synced from claude.ai and plugins the organization deploys through the app. These sessions also start without the skills enabled for the user's claude.ai account.

Plugins that Claude Code installs from marketplaces in managed settings still load. Before Claude Desktop v1.37937.0, such sessions failed at startup instead.